**Q: I have the engagement read scope for Zoom Contact Center, so I figured attachments and recording status would come along with it. Do they?**

They don't. The Zoom plugin's granular scopes reference, kept in Anthropic's knowledge-work-plugins repository, gives each of those endpoints a scope distinct from `contact_center:read:engagement:admin`. Getting an engagement's attachments requires `contact_center:read:attachment:admin`. Polling an engagement recording's status requires `contact_center:read:engagement_recording_status:admin`. The general engagement read scope is listed for the engagement itself, its events and its survey, so an app that also fetches attachments and checks recording status needs the two extra OAuth scopes.